**Q: We want to freeze Claude Code at one version on our build machines. `DISABLE_AUTOUPDATER` is the strictest switch available for that, isn't it?**

A: No, there is a stricter one. Claude Code 2.1.118 added the `DISABLE_UPDATES` environment variable, which completely blocks all update paths. That includes a manual `claude update`, so even someone running the command by hand is stopped. `DISABLE_UPDATES` is stricter than `DISABLE_AUTOUPDATER`, which makes it the variable to set when the goal is that no update route works at all. The machines need to be on 2.1.118 or later for it to be available.